**`match.condition` and its effect on editing a Claude Tag entry**

`match.condition` shows an extra condition on the request, written in Common Expression Language (CEL), for a Claude Tag domain entry. It's `null` when the entry has none. An entry that does have a condition is read-only, because the Claude Tag API can't set that field. The API still returns the entry, but it refuses to update or delete it, answering `400` with `domain_read_only`. Only Claude Enterprise organizations can use this beta API.